**Our dashboard needs live text from a Claude agent plus the complete message after each step. Can one tool runner give both?**

Yes. Pass `stream: true` to the beta tool runner in the TypeScript SDK, `client.beta.messages.toolRunner`. Each pass of the outer `for await` then yields a message stream covering one turn. Iterate that stream for events, and afterwards resolve it with `finalMessage()` to get the whole message, including its `content` and `stop_reason`.

```typescript
const runner = client.beta.messages.toolRunner({
  model: "claude-opus-5-6",
  max_tokens: 64000,
  tools: [getWeather], // a tool made with betaZodTool
  messages: [{ role: "user", content: "What's the weather in Paris and London?" }],
  stream: true,
});

for await (const messageStream of runner) {
  for await (const event of messageStream) {
    // live events for this turn
  }
  const message = await messageStream.finalMessage();
  console.log(message.stop_reason);
}
```

Check `message.stop_reason` at that point on every turn, before the runner goes on to execute any tool that the turn called.